**Q: I'm new to equity research and tend to open with background and build toward my view. How does Anthropic's earnings-reviewer plugin say an earnings update should start?**

It should start with the conclusion. The best-practices guide in the plugin's earnings-analysis skill (GitHub repository anthropics/financial-services) says to open with whether results beat or missed expectations and whether estimates go up or down. The gap between results and expectations, called the variance, should be quantified, as in "beat by $120M or 3%". The report also has to explain why results differed from expectations instead of just saying "revenue beat". Vague language counts as a mistake: "strong performance" with no numbers behind it fails, whereas the guide considers "$150M beat on $1.2B revenue" clear.